# Questions from a pull request author seeing Claude Approvals

**What is this check on my pull request?**
A check named **Claude Approvals** comes from Claude Approvals, a Claude Ship feature in public beta on Team and Enterprise plans. It tells you who still has to approve, according to a policy file in the repository that can set how many approvers a path needs and where Claude may approve.

**Is it related to the prompts I answer in Claude Code?**
No. Permission prompts belong to a Claude Code session, while Approvals is a check on GitHub pull requests.

**How do I read the title?**
The title names what is outstanding, as in **Waiting on human review from any person (1/2)**. When it opens with **(observe mode)**, the policy wasn't enforced at the time the check ran, and the check shows only what the policy would decide.

**How did it reach that result?**
Approvals reads the policy on the default branch, finds the rules that apply, takes the strictest of them, and counts approvals. Claude posts a comment explaining the reasons, so read that alongside the check.

**Why did a bot approve?**
A policy can let Claude post an approving review. The account depends on the situation:

- In github.com repositories where the Claude GitHub App reports the check, the review comes from `claude[bot]`.
- On a pull request that `claude[bot]` itself opened, the review comes from `claude-approvals[bot]`, once the Claude Approvals GitHub App has been added.